**Q: Are there results where the API ignores my tab inventory and adds no Tab Context text? I want the full list for my test plan.**

Three cases produce no footer even with the block present. In the Claude API's browser use tool (`browser_toolset_20260801`), the Tab Context footer is the tab listing that the API renders from your `browser_state` block. It is left out for:

1. Every `zoom` result.
2. A result that has no `text` block, such as an image-only `screenshot`. The exception is a block that reports a download event, because the API adds the download lines as a text block and the footer follows them.
3. A result with an empty `tabs` list when the call carried no `tab_id`, since there is no tab to name.

Separately, footers are deduplicated, so tab state identical to what was already rendered won't appear again.